**Keeping Claude Code inside an approved image**

To make sure developers run Claude Code only in a sanctioned environment, an organization controls where the software can be installed. Device management or software allowlisting tools block installation elsewhere, and the approved image becomes the channel through which developers receive Claude Code. External tools are needed because the built-in Bash sandbox is the sole approach Claude Code enforces on its own. This pairing of image distribution and installation control is the enforcement method for custom containers and VMs.